To draw a ring-shaped chart in an HTML dashboard, with a `cutout` of `'60%'` and the legend at `position: 'right'` (labels set to `usePointStyle: true` and `padding: 15`), Anthropic's build-dashboard skill supplies a ready Chart.js function. Segments take `COLORS.map(c => c + 'CC')` as fill, where `COLORS` is the dashboard's color array, with `borderColor: '#ffffff'` and `borderWidth: 2`. Sizing uses `responsive: true` together with `maintainAspectRatio: false`, and the chart is declared as `type: 'doughnut'`. The skill lives in the data plugin of anthropics/knowledge-work-plugins, and the function begins like this:

```javascript
function createDoughnutChart(canvasId, labels, data) {
    const ctx = document.getElementById(canvasId).getContext('2d');
```